**Docker Compose one-liner to drop the restored worker signing key?**

*We rotated the key that signs workers' tokens after our last backup of self-hosted Claude Managed Agents. Now we're restoring that backup and don't want the earlier key back in service.*

Pipe the delete statement into the `postgres` container from the old Compose directory:

```bash
echo "DELETE FROM store_config WHERE key = 'worker_token_key';" \
  | docker compose exec -T postgres sh -c 'psql -U "$POSTGRES_USER" -d "$POSTGRES_DB"'
```

Run it after you've swapped the databases, so that `$POSTGRES_DB` refers to the restored one, and before you start the server. Leave both variables unchanged, because the container supplies their values. On its next start, the server creates a new key. Deployments whose signing key hasn't been replaced since the backup don't need this command.